**Q: A colleague told me the Ravio MCP has tools for equal value categories and some kind of readiness check. Did she get that right?**

She did. The Ravio MCP, Ravio's connector for Claude, includes two tools for equal value categories: `create_equal_value_categories` and `add_role_to_equal_value_category`. As the names indicate, the first creates the categories and the second adds a role to one of them. It also includes two check tools, `check_euptd_first_time_setup` and `check_euptd_readiness`, one named for first-time setup and the other for readiness. All four appear in the tool list of Ravio's listing in the Claude marketplace, which states that the connector requires an Admin, HR, Market Analyst, or Recruiter role on a paid Ravio plan.